A first-year teacher at a rural school writes her own math units. She asks Claude for Teachers for a lesson, mentions no published program, and hopes the plan will not be full of another curriculum's routine names.

The math reference of the `k12-lesson-plan-creation` skill addresses this. When no sign of Illustrative Mathematics (IM) appears anywhere in the conversation, the lesson is treated as "not IM-confirmed", and Claude is told not to use IM-specific terminology. That rules out MLR names (IM's numbered routines, such as MLR 2, Collect and Display), *Compare and Connect*, and *Stronger and Clearer Each Time*.

Claude is to use Think-Pair-Share and Turn-and-Talk instead. Her plan still follows the problem-based sequence Launch → Explore → Discuss → Synthesize → Exit Ticket, with those two talk moves in place of the IM vocabulary.